Prompt caching in the Claude API was updated for ease of use on January 15, 2025. Once a developer set a cache breakpoint, the API automatically read from the longest prefix that had previously been cached. A month earlier, on December 17, 2024, Anthropic had described the feature as reducing costs by up to 90 percent and latency by up to 80 percent by caching and reusing prompt content. Both figures are upper bounds.